**Making a survey readout something leaders can commit to**

Survey results that only describe what employees said amount to findings to be filed. When every theme arrives with a proposed action, a leader has something to agree to while the meeting is still going. In Claude Cowork, the way to get that from an engagement survey brief is to request an action per theme, using the words "a draft 30-day action plan for each."